**Running an older CLI worker and planning to add memory**

A team whose self-hosted Claude Managed Agents setup (beta) runs a command-line worker should check its version before attaching memory stores to sessions. Version 1.33.0 is the minimum at which the `ant` CLI mounts them, so anything earlier falls short of the requirement. Teams that would rather run the worker from SDK code have an alternative in three languages: Python, TypeScript, and Go each provide a memory-mounting worker named `EnvironmentWorker`.